**Custom tools and related features in the Anthropic managed offering**

Custom tools, async tools included, are supported on Claude Models on Google Cloud (Anthropic managed), the Claude API operated by Anthropic and called from a Google Cloud project. Six related features are listed with no beta label: forced tool use, parallel tool use, programmatic tool calling, the tool search tool, strict tool use and fine-grained tool streaming. Four more are in beta: the tool runner, the tool runner compaction helper, the MCP connector and the client-side MCP helpers.